**Q: I read that a second reviewing agent improves Managed Agents workflow runs. Should my document Q&A bot get a checker agent for each answer too? Accuracy matters a lot.**

No. The second-agent review pattern in Claude Managed Agents (beta) is about the items of a dynamic workflow run, such as each contract in a large batch. An agent that answers one question at a time should still work out each answer itself, without extra checkers, voters or a second model pass. That holds however strongly accuracy is stressed, because each extra pass multiplies the cost of every answer.

For accuracy, give the agent the documents and tools it needs, tell it in its `system` prompt to check its own work before replying, and raise its effort above the model's default. A check in your code that calls no model, such as matching cited quotes word for word, is also fine.